The `tools` array has to be repeated unchanged in the Claude Messages API request that answers a mixed `tool_use` response, meaning one with client tool calls for your code plus a server tool still waiting. It keeps the waiting tool defined. Without that definition the request fails with a 400 `invalid_request_error`, which for web search includes ``but no `web_search` tool was provided``. Two more fields depend on the response: repeat the same `mcp_servers` if the waiting block is `mcp_tool_use`, and send the container ID back if a `container` was included.